# Questions and Answers: The Prompt That a Concept-Map Playground Generates

*What produces this prompt?*
A playground is a self-contained HTML explorer made by the playground skill in Anthropic's Playground plugin (repository anthropics/claude-plugins-official). In one built from the concept-map template, the user marks concepts (nodes) as known, fuzzy or unknown, draws relationships (edges), and copies the resulting prompt into Claude.

*What kind of prompt is it?*
The template calls for a targeted learning request shaped by the user's knowledge markings. It opens by naming the codebase or domain, then lists the nodes that the user understands, is fuzzy on, and has no idea about. The edges follow as a list in natural language.

*What does it ask for?*
The request reads: "Please explain the fuzzy and unknown concepts, focusing on these relationships. Build on what I already know. Use concrete code references."

*Which edges go into it?*
Claude is told to include only the edges that the user drew.

*Do known concepts get explained?*
The explanation request mentions only concepts marked fuzzy or unknown. Known nodes appear in the list of what the user already understands.

*What subjects might such a prompt cover?*
The template's example topics are a codebase architecture map of modules, data flow and state management; framework learning, such as how React hooks connect or Next.js data fetching layers; system design with services, databases, queues and caches; task decomposition from goals to sub-tasks, with dependency arrows and knowledge tags; and an API surface map of endpoints grouped by resource, shared middleware and auth layers.